The developer of a small online bookshop learns that checkout is failing. He wants an AI tool working inside his project from the terminal and needs to know what to type.

Anthropic's October 2025 article "Fix software bugs faster with Claude" gives two commands for Claude Code, its command line tool for agentic coding. This one installs it:

```
npm install -g @anthropic-ai/claude-code
```

This one launches it in the project:

```
claude
```

Claude Code also requires the Claude API or a Claude subscription. Once it is running, he describes the issue. In the article's checkout example, Claude Code analyzes the entire codebase, examines dependencies and provides specific reasons why checkout is failing. Anthropic claims in the article that typical debugging time drops from hours to minutes.